**Q: I've built payroll integrations, and employee payloads always include more than you asked for. What is Anthropic's small-business plugin supposed to do when a tool call returns that data?**

Read it for the step that needs it, then drop it. The plugin's shared file `small-business/shared/personal-data.md` (repository anthropics/knowledge-work-plugins) applies this whenever a tool result carries a field on its never-reproduced list. The field is not copied into working notes, not echoed back to confirm and not left in a rendered page. The file names likely cases: Gusto and QuickBooks Payroll employee payloads carry dates of birth, SSN flags and home addresses, and a vendor or card record carries the full number.